**Test plan for a Python wrapper around Claude in Microsoft Foundry**

The wrapper under test makes this call with Anthropic's Python SDK and Microsoft Entra ID authentication:

```python
from anthropic import AnthropicFoundry
from azure.identity import DefaultAzureCredential, get_bearer_token_provider

token_provider = get_bearer_token_provider(
    DefaultAzureCredential(), "https://ai.azure.com/.default"
)
client = AnthropicFoundry(
    resource="example-resource",
    azure_ad_token_provider=token_provider,
)
message = client.messages.create(
    model="claude-opus-5-6",
    max_tokens=1024,
    messages=[{"role": "user", "content": "Hello!"}],
)
```

**Case A: custom deployment name.** The string `claude-opus-5-6` works because a deployment's default name is its model ID. Run the suite against a deployment with a custom name and assert that `model` holds that name. A wrong value is one route to `Model not found`, `Deployment not found`, or `Invalid model parameter`.

**Case B: throttling.** Simulate `429 Too Many Requests`, the status for an exceeded rate limit. Expect retries whose waits grow exponentially.

**Case C: no rate limit headers.** Build mock responses without Anthropic's nine standard rate limit headers, since Foundry omits them. They are the `-limit`, `-remaining`, and `-reset` forms of `anthropic-ratelimit-tokens`, `anthropic-ratelimit-input-tokens`, and `anthropic-ratelimit-output-tokens`. The wrapper must not depend on any of them; rate limiting is managed with Azure's monitoring tools.

**Case D: rejected credential.** Simulate `401 Unauthorized` and expect a log message that points at the token's validity, as Entra ID tokens typically run out after 1 hour. For builds that use an API key, a `401` or `Invalid API key` message should direct the reader to the deployment's **Details** tab under **Build** > **Models** in the Foundry portal.